The thinking type `"enabled"` turns on extended thinking, and not every Claude model accepts it. Among the models in Claude Platform's thinking-types-by-model list, all except Claude Mythos Preview, Claude Opus 4.6, Claude Sonnet 4.6, Claude Opus 4.5, and Claude Haiku 4.5 return a 400 error for it. On a model that rejects `"enabled"`, the `interleaved-thinking-2025-05-14` beta has no effect, and adaptive thinking interleaves, meaning that it thinks between tool calls, with no beta.